A marketer wants to test a new message on the company's front page, but the designers are booked. Zapier's product marketing team uses Claude Cowork to prototype homepage messaging before involving design or engineering, as Anthropic's guide "Deploying Claude across your organization" describes. The team gives Claude the existing homepage as a baseline, loads a custom skill that encodes its voice, positioning intent and page-structure conventions, and asks for a revised concept in the new direction. Claude navigates to the live page, identifies the core modules and generates an HTML mockup detailed enough to judge copy and structure before anyone opens Figma. The operator stays in a review loop, giving directional edits while Claude Cowork regenerates, and keeps working on other things in parallel.